**Reference: granting and ending a custom Claude widget's access**

In Claude for iOS, custom Home Screen widgets (beta; Pro, Max, and Ultra plans) gain access through one step. A widget that uses a connected app (a connector), Claude, your location, or an outside website holds off until you tap "Allow" in the Claude app, and afterward it can use them while the app is closed. The label "Can read and make changes" on that sheet means that tapping a widget button can change things in the connected app, like archiving an email.

Ending access depends on the resource.

| To end access to | Do this | Result |
|---|---|---|
| Claude | In Artifacts, open the widget, tap "···," then "Permissions," and turn off the switch | The widget stops and says "Update in Claude" |
| A connected app | Follow the same steps, then tap "Pause widget and delete data" | The widget stops, says "Update in Claude," and loses its saved data |
| Websites or location | Delete the widget | Access is taken back |

On the web, reach the permissions through the menu on the widget's title, then "Details," then "Permissions." Taking back access to Claude or a connected app is immediate on the device you use. On other devices it takes effect when the widget next tries to use the app or Claude, or when you open the Claude app. Turning off location for Claude in iOS Settings stops new location readings.

Disconnecting an app or turning off its connector also erases the saved data of a widget that uses it. A widget fed by a scheduled task loses its data if Claude also listed that app in the widget. The task continues to run, and its last content comes back once you connect again and open the Claude app.